**For my Agent Skill I wrote `description: Use whenever the user uploads a PDF`. Triggering is the whole point of that field, isn't it?**

Triggering is half of it. The `description` in an Agent Skill's `SKILL.md` frontmatter must say both what the Skill does and when Claude should use it. Yours gives the "when" and leaves out the "what," so it falls short, just as a description listing only capabilities would. A custom `pdf-processing` Skill shows the two parts together:

```markdown
---
name: pdf-processing
description: Extract text and tables from PDF files, fill forms, merge documents. Use when working with PDF files or when the user mentions PDFs, forms, or document extraction.
---
```

The first sentence states the capabilities and the second states the triggers. You have up to 1,024 characters, with no XML tags.